A quick status transition or other early event can be missing from a Claude Managed Agents stream when the client connected only after it had sent its message. Waiting longer does not help, since events emitted before a stream opens never come through on it. They can still be read: `GET /v1/sessions/{id}/events` lists the session's events. The cause is sending first and opening the stream second, the reverse of the recommended stream-first ordering.